Prompt caching with Claude Opus 5.5 has a size condition and its own rates. The minimum cacheable prompt length is 512 tokens. Rates are quoted per million tokens (MTok) and compare with a base input price of $4 / MTok. A 5-minute cache write is $5 / MTok, a 1-hour cache write is $8 / MTok, and a cache read is $0.20 / MTok. These figures are specific to Claude Opus 5.5, since cache read pricing differs by model.